**Q: Where's the switch for skill scanning on Claude Enterprise? We use custom roles, if that matters.**

Go to Organization settings > Plugins & skills, select the "Policy" tab, and turn on **Skill and plugin security scanning**. Claude then checks each third-party skill and plugin your users upload or edit for malicious content before it can run. Custom roles give you an extra control. You can further define who scanning applies to by turning on the **Skill and plugin security scanning** capability for the roles that should have access to skill scanning. Scanning isn't available to organizations using customer-managed encryption keys (CMEK), zero data retention (ZDR), or HIPAA configurations.